**Plugin usage aggregated over many days**

For plugin usage rolled up across a period, the Claude API's Get Plugin Usage endpoint can return a single aggregated row per entity, much as the `/skills` analytics endpoint does. The caller supplies the first day of the period, which is included in the range. That day is given in UTC as YYYY-MM-DD and cannot precede 2026-01-01. The single-day `date` parameter must be left out. The parameter that enables this range-rollup mode is `starting_date`.

```
GET /v1/organizations/analytics/plugins?starting_date=2026-03-01&ending_date=2026-04-01
```